Start from the failure. If an inventory app on Claude Platform breaks when a tool is handed invalid inputs, it needs guaranteed schema validation of tool names and inputs, which comes from `strict: true` on the tool, known as strict tool use. If the trouble lies in the format of Claude's own reply, the fix is a schema in `output_config.format`, known as JSON outputs. Together these two make up structured outputs.